The standard entry in Claude Desktop's model picker gives one of two assumed context windows when the session runs through an LLM gateway. For a model that the session recognizes as having a native 1M context window, it assumes 1M tokens. For any other model ID without `behavesAs` in its `inferenceModels` entry, including an ID the session doesn't recognize, it assumes 200K tokens. Claude Desktop versions earlier than 2.19675.0 differ: there, the standard entry means 200K tokens for every model.